**The north star in Claude Tag**

A channel's north star in Claude Tag is the goal of an ongoing job: one measurable outcome, set by a person. "We launch on October 14 with no open blockers" is an example. Having this goal to work toward lets Claude propose work, where otherwise it would only respond when something is stuck.